`unrestricted` and `limited` are the two network policies for a Claude Managed Agents environment, the template from which session containers are created. With `unrestricted`, the container has full egress (outbound network access), except for a general safety blocklist. With `limited`, access is deny-by-default, and the developer opts in through three fields: `allowed_hosts`, `allow_package_managers` and `allow_mcp_servers`.